An ID beginning with `sesn_` comes back when Python code creates a session on a self-hosted Claude Managed Agents server. If the request carried a message, the agent starts on it at once, with no separate call to send it.

```python
import os

from anthropic import Anthropic

client = Anthropic()

first_message = {
    "type": "user.message",
    "content": [{"type": "text", "text": "Show the path of the working directory."}],
}
session = client.beta.sessions.create(
    agent=os.environ["AGENT_ID"],
    environment_id=os.environ["ENVIRONMENT_ID"],
    initial_events=[first_message],
)
```

Here `agent` and `environment_id` hold the two IDs that every session needs, and `session.id` holds the result. The parameter that carries the opening message is `initial_events`.